Kwame is assembling an access report for his game studio. Each row shows a person and their level of access to a team area on the Claude platform, and his parser needs the full list of strings that could appear in that column.

The list comes from `BetaWorkspaceRole`, the Workspace role type in the beta Workspaces API on the Claude platform. It has five values:

```
"workspace_admin"
"workspace_billing"
"workspace_developer"
"workspace_restricted_developer"
"workspace_user"
```

All five begin with `workspace_`. Two of them end in `developer`, so Kwame matches whole strings and not fragments, which keeps `"workspace_developer"` and `"workspace_restricted_developer"` in separate groups. He gives his report five categories, one for each value, and includes `"workspace_billing"` alongside the admin, developer, restricted developer and user roles.